**`error_code()` on a Rust API error**

`error_code()` is called on the API error in the Anthropic Rust SDK to get the code of a refused request. Rust needs it because the text of its error doesn't include the response body. This applies when the Claude Admin API rejects a customer-owned storage request for Enterprise Frontier Safeguards (EFS, beta). Other SDKs, such as Go, Java, PHP and Ruby, put the entire body into the error's text, where `error.details.error_code` can be looked up.